An outdoor advertising agency paid for the same billboard slot twice. Its worker process had crashed while booking the slot for an agent, came back, saw a request with no answer, and booked again.

A client of Claude Managed Agents using async tools (beta, header `managed-agents-2026-04-01`) prevents this with its own record of the calls that it has started. After a reconnect, the agency's worker compares each call that still appears to wait against that record, and never starts a recorded call again. If the booking is still in progress or has finished, the worker sends the result when it has it. If the crash lost the work, the worker sends an error result stating that the outcome is unknown. Calls missing from the record are answered in the normal way.